When a beta Claude API request to create a message needs to pass a list of beta values, the list goes in a header named `anthropic-beta`, which is an optional array of `AnthropicBeta` values. It is the only array among the optional headers of `POST /v1/messages`. A version string goes in `anthropic-version`, a user profile ID string in `anthropic-user-profile-id`, and a workspace ID string in `anthropic-workspace-id`. None of these is marked as required.